Priya writes firmware on a Windows laptop and moves between three repositories. She wants her team's setup to reach everyone who clones the motor-control repository, while her own habits follow her into all three.

Claude Code handles this with two directories that share a name. A `.claude` directory holds configuration such as instructions, settings, skills and subagents, and its reach depends on where it sits. A `.claude/` directory inside a project applies only to that project, so Priya puts the team setup there and commits most of its files to git to share them. The `~/.claude` directory in her home directory applies to all her projects on that machine, which suits her personal habits. On Windows, that home path is `%USERPROFILE%\.claude`.